**Q: Our ops mailbox is a mess every morning. If we hand it to an agent like Anthropic's guide suggests, does it just reply to everything that comes in?**

It doesn't reply to everything. In the shared-inbox triage use case of Anthropic's guide "The AI Investment Firm", the operations team has an agent watch its shared mailboxes. The agent sorts incoming requests and routes them. The requests it answers are the routine internal ones, and it answers them from systems of record, the firm's authoritative data systems. Anything close to its deadline gets escalated to the operations team.